**Q: Two workloads here: a gnarly architecture redesign and a nightly job that tidies changelog entries. Do both get the same Claude Fable 5 effort setting?**

Split them. Effort is the control that trades intelligence against latency and cost, and Claude Fable 5 has levels suited to each end of your range. `xhigh` is meant for the most capability-sensitive workloads, so the redesign is the candidate for it. `medium` or `low` is meant for routine work, which describes the changelog job. Going lower gives up less than you might expect: the lower settings on Claude Fable 5 still perform well, and they often exceed the performance that prior models reached at `xhigh`. For tasks between those extremes, `high` is the default to use.